**Q: Injury codes have those extra characters on the end. Does Claude have to add them itself, and should it tidy up the dots?**

Neither is needed under the icd10-cm-skill in Anthropic's anthropics/healthcare repository. The skill relies on the ICD-10 Codes connector for lookups, and the connector returns complete ICD-10-CM codes, including 7th characters (A/D/S) and X placeholders for injury codes. The skill's lookup step, Step 3, tells Claude to copy each code exactly as the connector returns it. If the returned code includes a dot, the dot stays. If it has no dot, Claude does not add one. The instruction rules out three kinds of change: "Do not reformat, strip, or extend what the connector gave you."